**Compaction with preserved thinking: status, platforms and models**

Compaction with preserved thinking is a beta feature whose header is `compact-2026-09-04`.

Platforms, each in beta:
- Claude API
- Amazon Bedrock
- Claude Platform on AWS
- Claude Models on Google Cloud (Google managed)
- Microsoft Foundry

Supported models:
- `claude-fable-5-2` and `claude-fable-5-1`
- `claude-mythos-5-2` and `claude-mythos-5-1`
- `claude-opus-5-6` and `claude-opus-5-5`
- `claude-sonnet-5-6` and `claude-sonnet-5-5`
- `claude-haiku-5-5`

The feature concerns whether thinking blocks in turns that follow a compaction summary stay valid.